**Isn't it a rule that each tool call gets exactly one result?**
*I've built several agents on the Claude Messages API, and a colleague says he sends two results for one call. That sounds like a bug to me.*

One result is the rule for ordinary tool calls, where the conversation stops until that single result arrives. Your colleague is probably using async tools, a stable Messages API feature on select models. An async call gets more than one result. The first is a `tool_result` block with `status: "running"`, which reports that the work isn't finished, and a later `tool_result` block carries the outcome. Because the call has already been answered once, the conversation goes on while the tool runs.